An empty list counts as the correct answer when a repeat pass over a pull request review uncovers nothing new. Findings already given in the agent's earlier answers are to be left out, so the reply holds new findings alone. Both points are set for the agent in the pr-review-crew quickstart of the GitHub repository anthropics/claude-quickstarts, in the prompt file named `again.md`.